**We're disabling the Compliance API for a while. I assume every kind of event stops being recorded until we turn it back on?**

Nearly, but there is one exception. When you set `state` to `disabled` with `POST /v1/organizations/compliance_settings` on the Claude API, the Compliance API turns off and so does the capture of organization activity events. Access Transparency events are different: they keep being captured while the Compliance API is disabled. After you enable the Compliance API again, its activity feed returns those Access Transparency events. Keep in mind too that the `disabled` request can be refused with a 400 error (`compliance_api_in_use`) if your organization has a feature that requires the Compliance API.